If a scheduled Claude Tag job was disabled after a single failed attempt to reach its GitHub repository, open the routine's page, which shows why. Being disabled on the first failure is the rule for one-time jobs. A single miss doesn't have that effect on a recurring job, which skips the run and tries again at its next scheduled time.